**My part pulls some geometry from another file. Is that something the Claude for Manufacturing design exploration skill cares about?**

Yes. The design-space-explore skill in Anthropic's Claude for Manufacturing plugin calls these external references: cases where a CAD model references geometry in another document, such as an assembly context or a derived part. They matter because they can break silently when a parameter change propagates through them. As part of its parametric check, which runs before any variants are generated, the skill looks for external references once for the model as a whole rather than parameter by parameter. It records the finding as `external_references_present`.